**New to this. Do I need a separate login to apply for Enterprise Frontier Safeguards on Claude Platform, or does my Console account work?**

Your Console account works. To apply for Enterprise Frontier Safeguards (EFS, in beta) on Claude Platform:

1. Open https://portal.anthropic.com/programs/efs-application and sign in with your Console account. If you're creating an account, select **Company or organization**.
2. Select the organization that applies.
3. Click **Start application** and follow the prompts.

An individual account can't apply. You need the Organization Admin role in the applying organization and in each organization already linked to it in the Verification Portal, plus a sign-in with a work email on your company's domain. Apply once for the whole company.